**Which Fibtec Limited plugin is marked "Anthropic verified"?**

Among the Claude plugin marketplace entries that show the "Anthropic verified" label is one credited to Fibtec Limited. It is used from Claude Code, and it is meant for generating ETL scripts, connectors and webhook handlers. The name of this plugin is ETL Integrator, and its page is at claude.com/marketplace/plugins/etl-integrator, where the credit line reads "Made by Fibtec Limited".